**What to look for in a skill a colleague sends you in Claude**

Code dependencies, bundled images or scripts, and anything directing Claude to connect to potentially untrusted external network sources deserve the closest reading in an unfamiliar skill. A skill is a folder of files that gives Claude specialized workflows, and reading those files shows what it does. Coming from a colleague doesn't exempt it: any skill from a less-trusted source should be reviewed before you enable it.